A symbolic link, a setuid or setgid bit, file capabilities, or write access for a group or another account each break the conditions for Claude Desktop's preinstalled programs on a Linux SSH host. The remote server and Claude Code must be regular files owned by root, beneath parent folders that root also owns. The people who connect over SSH still need to enter those folders and to read and run both programs. The ban on links covers every item inside the install folder and the folder itself, `/usr/libexec/claude-desktop-ssh`.